# How to prepare your servers for Cowork's January 4, 2027 encryption change

This procedure is for people who run servers that Cowork tasks contact through shell commands. Claude runs those commands in a virtual machine (VM) when a task runs on a user's computer. Beginning January 4, 2027, they might not connect to servers that support only finite field Diffie-Hellman key exchange or DSA keys.

1. **List the servers that tasks use.** Include SSH, SFTP and HTTPS servers, and note any PostgreSQL databases. Repositories on Azure DevOps or AWS CodeCommit don't belong in the update work, because tasks should reach them with `https://` URLs.

2. **Check each server.** Find out whether finite field Diffie-Hellman key exchange or DSA keys are all that it supports.

3. **Update the servers that are limited to those methods.**

4. **On an SSH server, run this command after changing its settings and before restarting it:**

   ```bash
   sshd -t
   ```

   The order matters. An SSH server won't start with settings that it doesn't support, so a restart that skips this step can leave the server down.

5. **Restart the SSH server** once that step is done.

6. **Tighten PostgreSQL connections.** Faced with an outdated server, `psql` and other PostgreSQL clients in a task might open an unencrypted connection rather than fail. Configure the connections that tasks make with this setting or a stricter value, which stops that fallback:

   ```text
   sslmode=require
   ```

Step 6 is a client setting and steps 2 to 5 are server work, so they can be done independently.